**Saving a customer-held EFS bucket on a Bedrock project: access needed**

To save an end customer's own bucket on that customer's Amazon Bedrock project, a platform offering Claude with Enterprise Frontier Safeguards (EFS) needs the customer to give its AWS role four permissions. Two apply to the KMS key: `kms:GenerateDataKey` and `kms:Decrypt`. The other two, `s3:GetObject` and `s3:PutObject`, apply to S3 and do not cover the whole bucket. The customer limits them to `amazon-bedrock-retention-storage-validation/*`. This grant is for the case where the end customer holds both bucket and key.